"What did that ticket cost us?" is the question an engineering director at a payroll-software company keeps asking about Claude-assisted work. The team plans in Jira, and a developer has been guessing the split by hand.

Tempo is the partner integration built for that question: it attributes usage and cost to Jira work items. It is one of several ready-made integrations that monitor Claude API usage and cost without custom code, and three others also center on spending:

- **CloudZero** is a cloud intelligence platform that tracks and forecasts costs.
- **Harness** is a FinOps platform for managing cloud and AI costs.
- **Vantage** is a FinOps platform giving observability into LLM cost and usage.

Had the director asked for a forecast of next quarter's Claude bill instead, CloudZero's description would be the closest match.